One tool keeps skipping the approval step in a translation bureau's project agent. The developer loaded the agent's configuration, changed a single value, the toolset's `default_config.permission_policy`, to `{"type": "always_ask"}`, and saved it all back. The tool that sends quotes to clients still runs unprompted.

Two rules of Claude Managed Agents on Amazon Bedrock (beta) combine here. A toolset's `configs` holds entries for individual tools, and an entry's permission policy overrides the toolset's. Also, an entry that is read and then sent back keeps its policy even when the toolset's policy changes in the same request. The quote tool's entry came back with its old policy and was resent with it.

The developer sets `{"type": "always_ask"}` on that entry directly, does the same for any other entry showing a different policy, resends the complete `tools`, and reads the agent again to confirm.